**Letting sessions reach a host through the Agent Proxy**

When Claude Code sessions on self-hosted runners need a host through the self-hosted Agent Proxy (public beta), first ask whether the host requires a sign-in. If it does, add a credential, and a secret reference lets that credential's value stay on the proxy's side. If no sign-in is required, add a **Domain** entry. Leave out the Anthropic API's host and the Anthropic hosts that are allowed by default. Both kinds of entry go in a Claude Tag bundle that applies to the runners' sessions.